**Q: In Claude Code `/usage`, yesterday's footer read `f to fix both`, today's reads `f to fix 2 of 3`. What do the numbers mean, and why the difference?**

The hint describes the `f` fix shortcut (v2.1.305 or later), which acts on recommendation rows in the plan usage breakdown shown on Pro, Max, Ultra, Team, and Enterprise plans. In `f to fix 2 of 3`, the 3 is how many rows are on screen and the 2 is how many of those Claude Code will act on when you press `f`.

When the hint lacks the word `of`, as in `f to fix both`, every displayed row gets acted on. So yesterday both rows were covered, while today one is left for you.